**If the agent deletes a file under `/mnt/memory` in my sandbox, is it gone from the memory store too?**

That depends on an `EnvironmentWorker` option. For self-hosted Claude Managed Agents (beta), `memory_sync_deletions` (TypeScript `memorySyncDeletions`, Go `MemorySyncDeletions`) determines whether files that the agent deletes locally are also deleted from the store.

A second option governs timing. `memory_sync_interval` (TypeScript `memorySyncIntervalMs`, Go `MemorySyncInterval`) is the shortest time allowed between two syncs of the attached memory stores while the session runs, and it defaults to 15 seconds. No timer drives it. The worker checks the interval after each call to a tool that runs in your sandbox, so the gap between syncs can be longer than 15 seconds when no such calls occur.